**Q: Our customer had a spend cap on our app under their old Claude organization. We just relinked them through a different organization of theirs. The cap follows the customer, right?**

It doesn't follow them. In Linked billing, a feature of the Claude Platform OAuth beta that lets your app bill a customer's own Claude organization for their usage, the spend cap for your app under the first organization isn't carried over when the customer moves to another one. Reusing the same user profile on your side doesn't change that. If the customer was counting on the old amount to limit usage through your app, they shouldn't assume that it's still in force for the newly linked organization.